Roughly 280 hours was the estimate for one research design; with Claude it took about 20. Time was only part of the benefit, since teams could also carry out deeper analysis and modeling than they had been able to before. Both claims come from Nayid Orozco, AI Solutions and Delivery Manager at Prosper Global, in Anthropic's Q&A with the global humanitarian organization.